**We have Defense Access now and want to move up to Red Team Access. Can we, and do we lose what we have while we wait?**

That depends on how you applied to the Cyber Verification Program (CVP). If you applied as a Claude Console or Claude Enterprise organization, you can apply for a higher tier, meaning Red Team Access or Specialized Access. Your Defense Access stays in place while Anthropic reviews the new application, so your current work isn't interrupted.

If yours is a Team plan organization, there's no higher tier to apply for. Team organizations are limited to Defense Access.